**Checklist: auditing custom tool names across a fleet of agents**

Run through these checks on every agent in Claude Managed Agents (beta, header `managed-agents-2026-04-01`) that defines custom tools, meaning tools with `"type": "custom"` that your own code executes.

1. **Compare new names with the built-in tools.** A new custom tool can't be called `bash`, `read`, `write`, `edit`, `glob`, `grep`, `web_fetch` or `web_search`. The request returns a 400 error.

2. **Look at prefixes.** A new name that starts with `mcp__` or `ant__` also produces a 400 error.

3. **Search existing agents for `ant__` tools.** Such a tool might still exist, and it blocks updates. The agent accepts an update only when that update includes `tools` (`Tools` in C# and Go) and the list no longer contains the name. Plan the rename or removal for the very next update.

4. **Trace where each affected agent is used.** A new session is refused with a 400 error if the `ant__` tool is on the session's agent after overrides are applied. It is also refused if the tool is on an agent in the `predefined_agents` list of `subagents` or of `workflows` (`predefinedAgents` in Java and PHP, `PredefinedAgents` in C# and Go). An agent with clean tool names can therefore fail because of a subagent.

5. **Leave current sessions alone.** Sessions that already exist aren't affected by the rule.

6. **Pick replacements that name the resource.** For tools that cover several services, use a resource prefix, as in `db_query` or `storage_read`. The prefix keeps selection unambiguous as more tools are added.